A junior programmer has copied an example server onto his laptop and is unsure where his app's credentials and callback address belong. He is following the Hello World Zoom App example in the Zoom plugin, a partner-built Claude plugin in anthropics/knowledge-work-plugins, which keeps four settings in a `.env` file that dotenv loads at startup:

```ini
ZOOM_APP_CLIENT_ID=your_client_id
ZOOM_APP_CLIENT_SECRET=your_client_secret
ZOOM_APP_REDIRECT_URI=https://xxxxx.ngrok.io/auth
SESSION_SECRET=generate_a_random_string_here
```

The first two values are the Client ID and Secret from the app's credentials in the Zoom Marketplace. `ZOOM_APP_REDIRECT_URI` is his ngrok HTTPS address with `/auth` on the end, because `/auth` is the route that receives the OAuth callback. `SESSION_SECRET` is a random string that he generates himself, and the server passes it to cookie-session as its key.